**Q: Agent Battle: `my_agent.py` with or without `--eval`. Difference?**

Without the flag you get a real run, and with it you get a scorecard. These are the two commands in the Agent Battle workshop from anthropics/cwc-workshops:

```bash
python3 my_agent.py
python3 my_agent.py --eval
```

The first starts a run. Every run lasts 5 minutes and posts to the leaderboard. Your best run is the one that counts, so the workshop's `/cwc-setup` command encourages participants to iterate freely. On that leaderboard, the most diamonds wins and the fewest tokens breaks ties.

The second command, with `--eval`, produces a scorecard in roughly 30 to 60 seconds and does no run.